`disable_parallel_tool_use` is an option placed inside the Claude API's `tool_choice` object, the parameter that controls when Claude uses tools. Set to `true`, it forces Claude to use at most one tool per response. Any `tool_choice` value can include it. Without it, Claude may request multiple tool calls in a single response, which is the default.

```json
{
  "tool_choice": {"type": "auto", "disable_parallel_tool_use": true}
}
```